`implementation("com.anthropic:anthropic-java:3.27.0")` is the Gradle line, written in the Kotlin DSL, that installs the Anthropic Java SDK. Its string has three colon-separated parts: the group `com.anthropic`, the artifact `anthropic-java`, and the version `3.27.0`. With that dependency declared, the project can use `AnthropicOkHttpClient` to reach the Claude API.

```kotlin
implementation("com.anthropic:anthropic-java:3.27.0")
```